A bootcamp instructor, Tomás, runs a tutoring tool written with Claude's TypeScript Agent SDK. Each course has its own project folder, and he wants the response style he picks for a course to apply right away and still be there when a student session starts next week.

The `updateSettings()` method on the `Query` object covers both needs. When Tomás names the `"localSettings"` source and passes `outputStyle` with a string value, the SDK merges it into the project's local settings file, `.claude/settings.local.json`. The running session switches to the new output style on its next request, and later sessions that load local settings keep using it.

`outputStyle` is the only key this source accepts. The call rejects if the request carries another key, if the session runs over a remote transport, or if the session's `settingSources` exclude `"localSettings"`.